A help desk vendor lets its agent write internal notes on tickets through the vendor's own function. The developer wants each note checked before it is written and can't find a toolset setting that covers this function.

In Claude Managed Agents (beta), that function is a custom tool, and its permission policy goes directly in the tool definition as `permission_policy`. Custom tools default to `always_allow` in the API. This Python example sets `auto`, under which the server allows the call, denies it or asks:

```python
agent = client.beta.agents.create(
    name="Support Agent",
    model="claude-opus-5-6",
    tools=[
        {
            "type": "custom",
            "name": "add_ticket_note",
            "description": "Add an internal note to one support ticket and return the note ID.",
            "input_schema": {
                "type": "object",
                "properties": {
                    "ticket_id": {"type": "string", "description": "The ticket ID"},
                    "note": {"type": "string", "description": "The text of the note"},
                },
                "required": ["ticket_id", "note"],
            },
            "permission_policy": {"type": "auto"},
        },
    ],
)
```

The vendor's application runs the tool, so it must act on each call's `evaluated_permission` before the policy is set.